**Why some terminal sessions lack the Claude apps gateway's labels**

When Claude Code terminal sessions from one group report different resource attributes than the fixed labels set under `telemetry.resource_attributes` in `gateway.yaml`, look at the managed policy that matches that group. Managed policies are the Claude apps gateway's settings per identity provider group, and a policy's `env` block can supply its own attribute value. That value replaces the gateway labels for matched terminal sessions. The variable responsible is `OTEL_RESOURCE_ATTRIBUTES`.